**In a multi-step tool loop, is it enough to opt in to the progress updates beta on the opening request?**

No. Progress updates are the brief notes that Claude writes between tool calls, and the `"updates"` value of `thinking.display`, which gives them text, is in beta. Each Messages API request that uses the value has to carry `thinking-display-updates-2026-08-18`, including every follow-up request that returns a tool result.

In the Anthropic Python SDK, pass it on each `client.beta.messages.create` call:

```python
betas=["thinking-display-updates-2026-08-18"]
```

Amazon Bedrock (bedrock-runtime) takes it in the request body, as an entry in the `anthropic_beta` array:

```json
"anthropic_beta": ["thinking-display-updates-2026-08-18"]
```

The setting also needs a model that supports progress updates, such as `claude-opus-5-6` or `claude-fable-5-1`.